Metrics logging in Claude Code creates an exception to zero data retention (ZDR). While metrics logging is enabled, productivity data, such as usage statistics, is exempted from ZDR and may be retained. An organization that runs Claude Code with ZDR and has this logging turned on should therefore not count that productivity data as covered by the arrangement.